**I'm the primary owner of a Claude Enterprise org under a parent. If I make a key with group scopes, is it limited to my org's groups?**

It isn't. Under centralized management (beta on Enterprise plans), primary owners of Claude Enterprise child organizations can create API keys for their own organization with `read:org_audit` or with the group scopes, `read:rbac_groups` and `write:rbac_groups`. Even though you create such a key for one organization, it still reaches all of the parent organization's groups.

Groups, which are collections of users who share the same roles, live at the parent level. The group scopes let a key read or manage groups and their members, so consider that parent-wide reach before you hand the key to anyone.